Picsart Media Studio, a plugin in the Claude marketplace, turns plain-language requests into editable scenes. According to its listing, those scenes draw on the user's clips and photos, files from Picsart Drive, text, and built-in templates, looks, and transitions. A user describes the video or image in ordinary words, and the plugin produces a scene that can still be edited.